`runToolsEagerly: true` treats toolset calls under an extra condition in the beta tool runner of the Anthropic TypeScript SDK. The option, used with `stream: true`, starts tools while the reply is still streaming. A toolset's call starts early too, provided that the toolset's earlier calls have ended. If they have not, the call waits for the reply. The toolset's `confirm` is still asked before each call runs.